Holding top-level effort steady kept the prompt cache usable in every case that one Claude test examined: across 9 continuations at the same effort, the prefix was re-billed 0 times. Switching that setting mid-conversation gave the opposite outcome, with the entire prefix charged again on each of 3 attempts. These counts describe one current top-tier Claude model and concern the top-level setting, not the per-message form. They come from a raw-API probe of effort switching.